Have the right machine and the right tool ready before adopting a certificate authority (CA) that setup added to an MCP tunnel in Claude Enterprise. For Docker Compose, work on the first host; any added hosts receive a copy of the new certificate afterward. For Helm, make the change in the cluster with `kubectl`. In either deployment, the certificate check that opens the repair runs with `openssl verify`, and the required version is OpenSSL 3.